A cluttered slide or a confusing chart in a first-draft deck can be fixed by continuing the conversation. The presenter identifies which slide is the problem, explains the message it is meant to carry and asks for options, such as three different visual treatments to choose from. Claude Academy's "Turn research into presentations" use case for Claude.ai calls this follow-up step refining specific slides, and applies it to any part of Claude's output that fails to get its point across.